Whether an encrypted API key from Claude Desktop on third-party (3P) works on a second device depends on the secure storage of the OS user account that saved it in the in-app configuration window. If that storage travels with the user, as it does in a Windows roaming profile carrying the user's DPAPI keys (DPAPI is the secure storage the app uses on Windows), decryption succeeds on the other device. If only the files are copied, decryption fails, because no other route to the key exists. The files in question are the `configLibrary/` files.